An enablement manager at a research institute wants to know which Claude products staff actually use. His current method is guessing from job titles, assuming engineers use the coding tool and scientists use something else.

Each local session in the Claude Compliance API names the product it ran in through `product_surface`. The values include:

- `cowork` for Cowork in Claude Desktop on the user's machine.
- `claude_code` for Claude Code.
- `claude_science` for Claude Science.
- `claude_in_chrome` for the built-in chat of the Claude in Chrome browser extension.

The field is on the object returned by `GET /v1/compliance/apps/sessions/local/{local_session_id}` and by the list endpoint, so he can count sessions by it. Values beginning with `office_agents` cover Claude for Microsoft 365 and the Google add-ins. His tally also needs room for `null`, which means the surface was not recorded, and for new values.